**We normally make multi-Region keys. Fine for Claude CMEK, or does it want particular settings?**

Choose a single-Region key. For customer-managed encryption keys (CMEK) on Claude Platform or Claude Enterprise, open the AWS KMS console, switch to the key's region, go to **Customer managed keys** and click **Create key**. On the Configure key step, make sure these options are selected:

- **Key type:** Symmetric
- **Key usage:** Encrypt and decrypt
- **Advanced options > Key material origin:** KMS
- **Advanced options > Regionality:** Single-Region key

The last two sit under **Advanced options**, so check them there before clicking **Next**. On the Add labels step that follows, enter an **Alias** for the key, such as `anthropic-cmek`.